Some fields of an Access Transparency event outlast the 6 years for which the Compliance API Activity Feed retains activities. They are the leaf fields, the part of each event serialized into the log's entry bundles, and they stay as long as the log does, with no expiry date. Neither side erases them: Anthropic deletes no entries, and the read-only endpoints give you no means of amending or deleting any. The record survives even the deletion of your organization. This is the retention behavior of the Access Transparency transparency log, which is in beta.